**Checking whether a Claude model works with a refusal retry credit**

Three Fable models (`claude-fable-5`, `claude-fable-5-1`, `claude-fable-5-2`), two Mythos models (`claude-mythos-5-1`, `claude-mythos-5-2`), three Opus models (`claude-opus-5`, `claude-opus-5-5`, `claude-opus-5-6`) and two Sonnet models (`claude-sonnet-5-5`, `claude-sonnet-5-6`) share support for one beta feature. That feature is fallback credit, in which a refusal can carry a token that a retry redeems for a cache credit. These ten IDs make up its whole supported list under the beta header `fallback-credit-2026-07-01`.